A two-person startup sells a release-notes tool, and Tomasz has so far hard-coded one GitHub token whenever a run starts. Now customers are signing up, each with a token of their own. Claude Managed Agents handles this with vaults: a vault is a per-user container of credentials, registered once and referenced by ID on each session for that user. With an `agent` that lists the GitHub MCP (Model Context Protocol) server and a `vault` holding the customer's credential, Tomasz creates an environment and then the session, using the Python SDK's `client.beta` namespace:

```python
from anthropic import Anthropic

client = Anthropic()
env = client.beta.environments.create(
    name="release-notes-env",
    config={"type": "cloud", "networking": {"type": "unrestricted"}},
)
session = client.beta.sessions.create(
    environment_id=env.id,
    agent={"type": "agent", "id": agent.id, "version": agent.version},
    vault_ids=[vault.id],
    title="Release notes run",
)
```

The credential is wired in through `vault_ids` at session creation, so the agent definition carries no token. The API looks up the matching MCP server URL on every tool call, and the agent never sees the token itself.